After a merger, two hotel groups share one concierge bot but not one cloud: one side reaches Claude through Microsoft Foundry and the other through Amazon Bedrock. The developer wants `reserve_table` to receive an integer guest count on both and is bracing to write a separate validator for each side.

Strict tool use covers both deployments. Setting `strict: true` on a tool definition makes Claude's tool inputs follow the tool's JSON Schema, with type-safe parameters guaranteed when the stop reason is `tool_use`. The feature is stable, and it is available through the Messages API on these platforms:

- Claude API
- Amazon Bedrock
- Amazon Bedrock (bedrock-runtime)
- Claude Platform on AWS
- Claude Models on Google Cloud (Anthropic managed)
- Claude Models on Google Cloud (Google managed)
- Microsoft Foundry

Should a third brand join on Google Cloud, both the Anthropic managed and the Google managed offerings are on the list.